**Checklist before flipping on domain claiming in Claude Enterprise?**

Four conditions have to be true first:

- Your domain is verified, which proves that you own it.
- Organization creation on that domain is restricted.
- Single sign-on (SSO) is enforced. Having it configured is not enough.
- Provisioning, either JIT or SCIM, is live.

Domain claiming is the step that routes everyone signing in with your company's email domain into your Claude Enterprise organization. These four items make sure that each person on the domain can still get in after their account moves. Confirm all of them before you initiate the claim, because turning it on can't be undone.